**An expired CA on one install: test it or not?**

Of three installs on a Claude Enterprise MCP tunnel, one has an expired certificate authority (CA). That install needs no testing before a revocation, just like an install with a revoked CA or one serving no requests, yet its CA is still written on the in-use list. The two active installs must prove themselves on the CA that stays, and any CA replacement under way blocks the revocation. The proof is a tool call test. With a research preview tunnel, follow this only from release 3.0.0.